Checking whether one image is small enough for Claude involves two measurements. The first is pixels: 8000x8000 px is the maximum, and a tighter cap takes over once a request carries more than 20 images. The second is the base64-encoded size, and the answer depends on where the request goes. Up to 10 MB is allowed on Claude Models on Google Cloud (Google managed) and on the Claude API, while only 5 MB is allowed on Amazon Bedrock.